Once test values exist for a prompt template, the next step is to see how Claude answers the completed prompt. The Claude Cookbook's Python notebook on synthetic test data substitutes every value with `filled_template.replace(f"{{{{{var}}}}}", value)`, where the f-string yields a placeholder such as `{{QUESTION}}`. It then sends the result to `claude-sonnet-5-5` as a user message with `max_tokens=8000`. The function responsible is `call_claude_with_template`, which takes the template and a dictionary of values.

```python
reply = call_claude_with_template(
    "Describe the {{topic}} of a {{animal}}.",
    {"animal": "cat", "topic": "movement patterns"},
)
```